A used-car advice bot chats briefly about budget and mileage, then produces a final comparison of three vehicles. The developer wants Claude Sonnet 5.5 to put more work into that last reply and is looking for the simplest change.

The top-level effort value, `output_config.effort`, applies to the whole Messages API request. Sending a new value on the next request runs that later part of the conversation at the new level. In Python, after earlier turns at `low`:

```python
import anthropic

client = anthropic.Anthropic()
response = client.messages.create(
    model="claude-sonnet-5-5",
    max_tokens=4096,
    messages=[
        {"role": "user", "content": "I need a reliable hatchback."},
        {"role": "assistant", "content": "Which cars are you considering?"},
        {"role": "user", "content": "Compare a Yaris, a Fit and a Swift."},
    ],
    output_config={"effort": "high"},
)
```

Top-level effort shapes the rendered prompt, so the switch can invalidate all or part of the prefixes cached in earlier turns. A bot relying on prompt caching should weigh that, or use per-message effort where supported.